**How do I force a fresh token right now after the auth server refused a grant?**

Replace the `wag` credential. In Claude Managed Agents (workload authorization grants, beta), sending the session another message is the ordinary retry. After a refused grant, however, Anthropic backs off before sending another one, and new sessions are subject to the same backoff. Record the credential's values, archive or delete it, and create it again, for example with the `ant` CLI:

```bash
ant beta:vaults:credentials create \
  --vault-id vlt_011CZkZDLs7fYzm1hXNPeRjv \
  --display-name Tickets \
  --auth '{type: wag, mcp_server_url: "https://mcp.example.com/mcp", scope: "tickets:read"}'
```

Use the `--auth` flag, because some `ant` releases silently drop `scope` when it arrives through standard input.